An administrator who points `sshClientPath` at an OpenSSH client under `%LOCALAPPDATA%\` on a Windows device, but leaves `sshTransport` unset or sets it to `auto` or `builtin`, breaks SSH remote sessions in Claude Desktop. Only `system-openssh` works with such a per-user client, which Claude Desktop supports from version 4.4212.0. Connections also fail when a condition for the per-user client is unmet, for example when machine policy doesn't hold the unexpanded path as a `REG_SZ` value. In each of these cases, the user sees the card "Ask your IT team to fix the configured SSH program".